One query builder for usage and a separate one for money: that was the plan of a developer making an internal portal for a landscaping firm, where each Claude project is tagged with a crew.

A single builder is enough for the project part. The usage endpoint and the cost endpoint of the Usage and Cost Analytics API take the same project and project tag parameters, in beta under the header `analytics-usage-cost-2026-08-24`. They offer four choices:

- One row for each project: `group_by[]=claude_project_id`
- One row for each value of a tag: `group_by[]=tags.claude_project[crew]`
- Only named projects: `claude_project_ids[]=claude_proj_...`
- Only usage with one tag value: `tags[claude_project][crew][]=north`

The key `crew` and the value `north` are the firm's own, while `claude_project` stays as written. A tag filter's key and value travel in the URL and can appear in request logs.